A longtime contributor, Father Okoye, runs a parish website by day and drafts a proposal changing how the Model Context Protocol (MCP) project governs itself. He plans around the ordinary vote: seven calendar days, with approval from more than half of eligible voters. That plan is incomplete. MCP's SEP-3398, accepted on 2026-10-14, defines the review and voting process for SEPs, the project's formal proposals, but it points governance amendments to a higher bar.

Where a proposal amends governance, the stricter requirements of SEP-2085, on governance succession and amendment, apply to the proposal itself, its comment period, and its approval. He should prepare against SEP-2085 from the start. He also cannot assume that the voting process displaced the Lead Maintainers, because SEP-3398 leaves their existing authority in effect.